**I requested a data export from my personal Claude account as a backup. Can I start the move to our Team org now and download the file later?**

Download it first. Exporting your data is the right way to keep a copy of your chats, but the link for that export stops working once the personal account closes, and the account closes as part of moving into a Team or Enterprise organization. Have the file saved before you start the move. Keep in mind what the backup lacks, too: the export doesn't include the original files you uploaded.